The advisor strategy is a beta feature of the Claude Platform in which one model consults another. Faster, affordable models call more intelligent models, and the more intelligent models evaluate plans or work. Anthropic gives improved performance as the aim of the arrangement.